The roadmap-update skill in Anthropic's product-management plugin describes roadmaps as "zero-sum against capacity". Each addition uses capacity that some existing item would otherwise have had. The skill therefore tells Claude that whenever a user asks to add something to the roadmap, it should always ask "What comes off?" or what moves to make room.